Runners in a city marathon each get a personal recap written by Claude. The organizer's developer intends to keep the runners in a list and pair the first answer with the first runner, the second with the second, and so on.

That pairing breaks with the Message Batches API, because results arrive in any order. Position must never be used for matching. The Java SDK gives every request its own key instead: each `BatchCreateParams.Request` passed to `.addRequest(...)` carries a `.customId(...)` alongside its `.params(...)`.

```java
BatchCreateParams.builder()
    .addRequest(BatchCreateParams.Request.builder()
        .customId("request-1")
        .params(BatchCreateParams.Request.Params.builder()
            .model("claude-opus-5-6")
            .maxTokens(16000L)
            .addUserMessage("Write a race recap for a 3:52 finisher")
            .build())
        .build())
    .build();
```

The developer records which runner `"request-1"` belongs to. When results come in, `customId()` on each response returns that value, and the recap goes to the right person.